**Q: Does the Zoom plugin for Claude have anything for when a Meeting SDK integration breaks, or is it only for planning and building?**

It covers breakage too. The Zoom plugin is a partner-built Claude plugin in Anthropic's `knowledge-work-plugins` GitHub repository, made for planning, building and debugging Zoom integrations. Its `meeting-sdk` skill includes a troubleshooting reference at `partner-built/zoom-plugin/skills/meeting-sdk/references/troubleshooting.md`. That guide addresses common Zoom Meeting SDK problems across all platforms, grouped into failed meeting joins, authentication issues, video problems, audio problems and web-specific issues. Each of these groups is a table that pairs a symptom with a possible cause and a solution. The guide also gives CSS fixes for web layouts and a list of steps for getting support.